**Q: I want to adapt the assistant-ui Managed Agents analyst into an unattended scheduled job. My guess is that leaving bash on `always_ask` would hang it. True?**

True. With the `always_ask` permission policy, a Claude Managed Agents session parks on each `bash` call until someone allows or denies it. The README of Anthropic's assistant-ui quickstart advises matching the policy to the surface. `always_ask` belongs in the chat app because a human is at a keyboard to answer it. A scheduled or headless deployment wants `always_allow`, or bash turned off; otherwise the session parks forever waiting for a click that never comes.